**What goes in Username and User ID when linking a Keycloak user to a Managed Agents agent?**

*How does Keycloak know which user a grant belongs to? I don't know what to type in the link form.*

Open the user's **Identity provider links** tab and link the provider for your self-hosted Claude Managed Agents deployment. Enter the agent ID as **Username** and the `sub` of the agent's workload authorization grant as **User ID**.

Build the `sub` from the deployment's issuer URL with `wimse` in place of `https`, followed by `/issuers/default/agent/` and the agent ID. With placeholders, an issuer URL of `https://<issuer>` gives:

```
wimse://<issuer>/issuers/default/agent/<agent ID>
```

If the operator gives you a tenant ID for the agent, use it in place of `default`. Should the `sub` change, grants fail until you update the links.